**Two values files, annotated**

These excerpts come from a Kubernetes deployment of self-hosted Claude Managed Agents whose operators are enabling the egress gateway, the proxy between sandboxes and the internet, and who already restrict the server's API port themselves.

`cma-server-values.yaml`:

```yaml
egressGateway:
  enabled: true
  proxyAddress: 34.118.224.53:3128
  ownAPIPortPolicy: true
server:
  config:
    egress:
      allowed_hostnames:
        - api.github.com
```

- `proxyAddress` pairs port 3128 with an unused IPv4 address in the Service range, which `kubectl get svc -A` reveals under `CLUSTER-IP`. An existing `server` block absorbs these lines by merging.
- `ownAPIPortPolicy` preserves the operators' limit. Without it, the upgrade's network policy admits all sources on port 8400, and since policies add up, their restriction would stop working.
- With the flag set, their policies must admit on 8400 the clients or load balancer, the dispatcher and sandboxes in `cma`, and pods in `cma-server` labeled `anthropic.com/role: environment`.
- `server.telemetry.prometheus.scraper.namespace` is absent on purpose. It normally names Prometheus's namespace, because the chart's policy closes metrics port 9464. With the flag, the scraper is allowed on 9464 in the operators' own policies.

The file takes effect through `helm upgrade cma-server kubernetes/server/chart --namespace cma-server -f cma-server-values.yaml --wait`.

`cma-values.yaml`:

```yaml
egress:
  mode: gateway
  gateway:
    serviceIP: 34.118.224.53
    serverService: cma-server
    serverEgressService: cma-server-egress
    apiServerCIDRs:
      - 203.0.113.10/32
```

- `mode: gateway` turns on the sandboxes' side, and the file's other `egress` values stay.
- The two Service names are those of a new install. `kubectl -n cma-server get svc` prints the actual ones.
- `serviceIP` repeats the chosen address, and `apiServerCIDRs` holds the cluster's API endpoint.